A consultant maintains a reporting script for several clients and is laying out its columns. She wants to know which clients will have an entry about data retention for API usage. In the Claude Compliance API, the response from `GET /v1/compliance/organizations/{organization_id}/settings` reports the API zero data retention setting for Claude Console organizations. It belongs to the settings that report a compliance arrangement with Anthropic, which are the exception to the rule that settings administrators cannot change are left out. The value says whether the arrangement is in place at the organization level. She should keep this column separate from the Claude Code zero data retention setting, a different entry that is reported for Claude Enterprise organizations.